The Code with Claude 2026 Code of Conduct is the set of behavior rules for Code with Claude, the conference held in San Francisco, London and Tokyo. All attendees, speakers, sponsors and volunteers must agree to abide by it, and Anthropic enforces it throughout the conference. The document forms part of the Code with Claude Terms & Conditions. Where it uses a capitalized term without defining it, the term has the meaning given in those Terms & Conditions.